**Permission dialogs in Claude Code 2.1.235**

Permission dialogs, where Claude Code asks the user to grant an action, were improved in version 2.1.235 on August 18, 2026. The display text and the "don't ask again" options were made to always match what a grant would cover. In addition, the "don't ask again" option began to be withheld whenever the contents cannot be fully displayed.